**Can any of the Opus-based security products help while we're still waiting on a vendor's patch?**

TrendAI Vision One addresses that window. According to Anthropic's May 21, 2026 article, it uses Claude Opus-assisted vulnerability research to help enterprises across 185 countries identify exposure and mitigate risk through virtual patching. Validated findings also flow into the TrendAI Zero Day Initiative for coordinated disclosure, helping protect at-risk systems up to 96 days before a vendor patch is available. Rachel Jin, Chief Platform and Business Officer and Head of TrendAI, said: "As AI accelerates vulnerability discovery, the real challenge for defenders becomes remediation at scale."